# From network decision to policy change in openshell-policy

The openshell-policy reference in anthropics/claude-quickstarts confines the tools of Claude Managed Agents sessions to NVIDIA OpenShell sandboxes. It enforces a network policy in each one and turns what it observes into evidence for later policy changes.

Enforcement happens in the supervisor. Every sandbox has one, and it applies the policy outside the agent's process. Each network decision it makes is streamed as an OCSF event to the OpenShell gateway on the sandbox host. The gateway keeps a buffered stream of each sandbox's log, and it also handles sandbox lifecycle, policies, the proposal inbox and hot reload of network rules.

Reading those streams is the job of the audit collector, `agentpolicy collect-audit`, which follows every worker sandbox. Allowed decisions that the sandbox's policy explains are kept as evidence of use. Denied decisions are kept too, but apart, as a record.

The operator then acts by hand. A profile is a kind of agent, and its starting grants are the access its sandboxes begin with on top of a shared base. `agentpolicy promote` and `agentpolicy shrink` print a proved change to those grants as a diff, and `--apply` writes it. Whether one policy stays inside another is a containment decision, and `openshell-prover` on the sandbox host makes all of them. When something has to be halted, `agentpolicy stop` and `agentpolicy resume` form an on-demand kill switch, whose path the reviewer service's circuit breaker also uses.

The chain depends on each stream coming from the sandbox it claims to come from. The gateway holds a CA key and a JWT signing key in `state/openshell/pki`. These can mint client certificates and forge a sandbox's identity, and with it the sandbox's log stream and proposals. Neither reaches a sandbox, and the CA key, which nothing needs after `make pki`, should be moved off the host.